**Q: We're setting up Enterprise Frontier Safeguards. When the Claude API eligibility tables say "not stored", does that mean nothing gets stored anywhere?**

Under Enterprise Frontier Safeguards zero data retention (EFS ZDR, currently in beta), "not stored" has a narrower meaning: Anthropic doesn't store it. Sealed Safety Data is sent to your own storage.

Two other limits apply when you read the feature eligibility tables for EFS ZDR. The ratings cover `api.anthropic.com` only, so they don't describe EFS ZDR eligibility on any other platform. Timing matters as well, because EFS ZDR applies once your organization's setup takes effect. Since you're still configuring it, check how long changes take before you treat requests as covered by the arrangement.